**Getting a token count from Rust**

When a Rust application needs a token count instead of a generated `Message`, the endpoint involved is `POST /v1/messages/count_tokens` and the value that comes back is typed `MessageTokensCount`. The request is described with `MessageCountTokensParams`. In the Anthropic Rust SDK this operation lives with the other message methods and is invoked as `client.messages().count_tokens`.

```rust
// count_params: MessageCountTokensParams
client.messages().count_tokens(count_params).await // MessageTokensCount
```